**Two of my Claude Code sessions have the same name. Any way to see which is which?**

Run `/list-agents` and look at the working directories. The command shows the sessions Claude can reach, and for each local session it prints the directory that session is working in, so identically named sessions can be distinguished when they run in different directories. There is one exception: while the session where you run the command is connected to Remote Control, Claude Code leaves the working directories of local sessions out of the output.